Organization webhooks are an exception to the usual admin sign-in of Claude's `ant` CLI. That sign-in requests the `org:admin` scope under a separate profile, and it serves organization commands such as `ant organization:users list`:

```bash
ant auth login --profile admin --admin
```

For organization webhooks, this command isn't the one to use. They have a sign-in procedure of their own, which you follow instead.